**The wiring probe and its in-loop counterpart**

The wiring probe is a check run before the `/claude-api hillclimb` loop starts, and it proves that a mechanism in a Claude-powered app, such as a tool call or a memory write, can work. Capability is all that it establishes. Whether the mechanism fired in a particular round is a separate question, and the probe's in-loop counterpart answers it: the engagement rate, tracked each round as its own column beside the score.